Holding a token with the `org:admin` scope is not enough to make the Claude Platform SDK or the `ant` CLI send it. If the shell still has an API key in its environment, both tools choose the key. Two conditions get the token onto each request for your Claude Console organization: the key variable is cleared with `unset ANTHROPIC_API_KEY`, and the token is exported as `ANTHROPIC_AUTH_TOKEN`. From then on, the active CLI profile makes no difference in that shell, because the exported token is what accompanies all calls made there.